**The log that records MCP connection failures**

When a local server such as the Filesystem Server does not connect to Claude Desktop, the general record of Model Context Protocol (MCP) connections and of failed connections is the one to open. Claude Desktop keeps that record in a file named `mcp.log`. Look for it under `~/.config/Claude/logs` on Linux, under `~/Library/Logs/Claude` on macOS, or under `%APPDATA%\Claude\logs` on Windows.